Staff handbooks at a hotel group come from a Python script that has always run with reasoning off, `high` effort and `max_tokens=4096`. Its maintainer needs a ticket listing everything to change for Claude Sonnet 5.6, where thinking can't be disabled.

Messages API code that ran without thinking needs four changes:

1. Send `thinking: {"type": "adaptive"}`, or omit the field. Adaptive means the model determines when and how much to think.
2. Begin at `low` effort, where Claude Sonnet 5.6 thinks less but checks its work less.
3. Raise `max_tokens`, because thinking uses output tokens.
4. Handle thinking blocks in responses.

The handbook request becomes:

```python
client.messages.create(
    model="claude-sonnet-5-6",
    max_tokens=20000,
    thinking={"type": "adaptive"},
    output_config={"effort": "low"},
    messages=[{"role": "user", "content": "..."}],
)
```

The increase from 4,096 to 20,000 matches the roughly 16,000 tokens recommended for documents. The fourth change happens in the response code, which should read content blocks by `type`.